"This study is everywhere, but did anyone ever push back on it?" A science journalist on deadline has found a paper that backs the angle of his story. Before quoting it, he wants to know how other researchers have treated its findings.

Scite, which is listed in the Claude marketplace, describes citations built for this question. Its listing says that each Scite response is backed by real scientific sources, and that the citations show how studies have been supported, disputed, or contextualized by other researchers. With Scite added to Claude, the journalist can ask about the topic and read the citations for those three kinds of reception. If later researchers disputed the paper, he can report that disagreement alongside the original finding, and if they supported it, he can cite that work too.